A launch that sharply increases traffic to one Claude model has more to consider than the rate limits that Anthropic manages for the organization. On Claude Models on Google Cloud (Anthropic managed), the pace of the increase is itself capped, measured on the Anthropic organization's token usage for that model. These caps on the speed of growth are called ramp limits, and they sit alongside the rate limits.